Managed MCP is a Claude Code control that gives an organization central control of the agent's tool surface, meaning the tools available to the agent. MCP itself is an open standard. The Claude Academy AI-native SDLC playbook lists managed MCP after plugins and private marketplaces and before enterprise deployment in the rough order a platform team would roll out controls.